**Predict the outcome: six tool calls against one path policy**

A self-hosted worker for Claude Managed Agents (beta, header `managed-agents-2026-04-01`) runs its tool calls in an `AgentToolContext` from the Python SDK, configured as follows:

- The working directory is `/workspace`.
- `allowed_roots` contains `/data/catalog` and `/data/drafts`.
- `read_only_roots` contains `/data/catalog`.

The tools come from `beta_agent_toolset_20260401(env)`, where `env` is that context. The function returns `bash` and five file tools: `read`, `write`, `edit`, `glob` and `grep`. Decide what the path policy does with each call before you look at the answer column.

| Call | Answer |
| --- | --- |
| `grep` in `/data/catalog` | Permitted. `allowed_roots` extends the reach of the file tools beyond the working directory. |
| `edit` on `/data/catalog/items.csv` | Refused. `write` and `edit` reject paths under a directory in `read_only_roots`. |
| `write` to `/data/drafts/plan.md` | Permitted. The directory is allowed and not listed as read-only. |
| `read` of `/opt/other/notes.txt` | Out of reach. The path is neither in the working directory nor under an allowed root. |
| `bash` command that overwrites `/data/catalog/items.csv` | Not blocked by the policy. `read_only_roots` does not bind `bash`. |
| `bash` command that lists `/opt/other` | Not blocked by the policy. `allowed_roots` has no effect on `bash`. |

The last two answers share one cause. The confinement is a guardrail for the file tools only, not a sandbox, so it does not isolate the agent.

The answers hold in the other SDKs. TypeScript uses `allowedRoots`, `readOnlyRoots` and `betaAgentToolset20260401(ctx)`. Go uses `AllowedRoots`, `ReadOnlyRoots` and `agenttoolset.BetaAgentToolset20260401(env)`.